A solo developer named Dele wrote his own HTTP wrapper to fetch MCP (Model Context Protocol) server listings from the official catalog. It works, but he would rather import a ready-made library than maintain request code by hand.

The catalog is the official MCP Registry, and client SDKs for its API fall within the scope of the MCP Registry Working Group: client libraries, generated or hand-maintained, that help clients and sub-registries integrate with the registry API. The group's charter names, as one success criterion, having at least one client SDK available for registry consumers, and either a generated SDK or a maintained one satisfies it. The related work item, client SDK generation and publication, is at the Ideating stage with a Q3 2026 target and no champion yet. Dele can follow it in the `modelcontextprotocol/registry` repository or the `#registry-dev` Discord channel.